`-retention-days` makes `cma-dispatcher`, the Kubernetes dispatcher for Claude Managed Agents, delete suspended sandboxes that have been idle longer than the given number of days. Its default is `0`, which means off. `-max-concurrent-handoffs` sets how many sessions are provisioned at once. It also defaults to `0`, but here `0` tells the dispatcher to read the warm pool's replicas, and to use 8 when that read fails.